The Model Context Protocol (MCP) public Discord server, at https://discord.gg/modelcontextprotocol, is the public chat that the MCP project maintains. It has open chats for interest groups, the groups that identify and articulate problems MCP should address through open discussion. Not every conversation is necessarily public, because the project may have private channels for certain communications.